An IT trainer named Marcus is preparing a one-page cheat sheet for staff who have just connected their team chat to Claude Code. He wants a complete list of the shortcuts people can type, so that nobody has to guess at them.

The Slack plugin for Claude Code, found under `partner-built/slack` in Anthropic's knowledge-work-plugins repository, provides five slash commands, each beginning with `/slack:`. Marcus can copy them onto his sheet as follows:

```
/slack:summarize-channel <channel-name>
/slack:find-discussions <topic>
/slack:draft-announcement <topic>
/slack:standup
/slack:channel-digest <channel1, channel2, ...>
```

In order, these summarize one channel's recent activity, find discussions on a topic across channels, draft an announcement and save it as a draft, generate a standup update from the user's recent Slack activity, and produce a digest covering several channels. Only `/slack:standup` takes no argument.